**Q: I assumed that every Claude model can be used under a zero data retention arrangement. Does that include Claude Fable 5.2?**

That assumption doesn't hold for this model. Claude Fable 5.2 (`claude-fable-5-2`) has a model-specific requirement of 30-day data retention. It isn't available under legacy zero data retention, abbreviated Legacy ZDR, unless Anthropic expressly authorizes it.

Being on Legacy ZDR therefore doesn't give an organization access to Claude Fable 5.2 on those terms. Using the model under Legacy ZDR takes express authorization from Anthropic, and without that authorization the 30-day retention requirement applies.